A status note in Claude Code that counts unrecognized surface entries points to the array in the managed setting `strictPluginOnlyCustomization`, deployed by the organization. Entries that the installed version doesn't know as surfaces lock nothing, and the count lets administrators look for typos. A value of the wrong type has the opposite effect: anything other than a boolean or an array reads as `true`, and all four surfaces are locked. This fallback requires Claude Code v2.1.282 or later.